**Strict tool call, streaming, no `content_block_stop`. Broken response?**

*The `tool_use` block opened and never closed. Also got the arguments in one lump.*

Both are allowed when the Claude Messages API streams a strict tool call. The input might arrive all at once at the end of the call instead of in gradual `input_json_delta` pieces. The `tool_use` block can also stay open, meaning that no `content_block_stop` event is sent for it. When a block is left open, no further content block follows it.

Don't make your parser wait for every block to close, and don't decide whether to execute a tool from block events. Use the stop reason, which arrives as `stop_reason` in the `message_delta` event: run tool calls only when it is `tool_use`. With any other stop reason, leave the tool unexecuted, even if some input has already streamed.